`sandbox.filesystem.denyRead` in Claude Code takes an array of path strings. It is accepted in all four settings files: user (`~/.claude/settings.json`), project (`.claude/settings.json`), local (`.claude/settings.local.json`) and managed (what an organization deploys). The key is unset by default, which leaves sandboxed commands with the default read access, and that default already excludes common credential locations.

```json
{
  "sandbox": {
    "filesystem": {
      "denyRead": ["~/.pgpass"]
    }
  }
}
```